The `instructions` setting of threshold compaction (beta, Claude Messages API) takes a prompt for the step that summarizes older context. It is the way to prevent a failure seen on requests that define `tools`, where the requested model calls a tool during summarization and the `compaction` block comes back with `content: null`. Set `instructions` to a prompt that explicitly forbids tool calls, such as:

```text
Summarize the transcript inside <summary></summary> tags. Include relevant information in the summary for continuing the task in the next context window. Do not call any tools while writing this summary; respond with text only.
```